Two item types get their own branch in the reg-feed-watcher skill, which ships in the regulatory-legal plugin of Anthropic's claude-for-legal repository: the ANPR (Advance Notice of Proposed Rulemaking) and the RFI (Request for Information). The skill describes both as pre-rule items. They do not change the law or impose requirements, so their compliance impact is zero until a rule issues. They do carry real comment deadlines and signal the regulator's direction, which makes them review-worthy for strategy, not for compliance.